A predicted cost cut of ~32% turned into no saving in one measured cost-reduction search for a Claude-powered app. The team had registered 80% cost intervals in advance for two cleaned-up prompt configurations, and each one's measured cost exceeded the top of its interval. What had been targeted was turn-inflating ritual: mandatory plan files, re-reading after each edit, and running the whole test suite after each change. The case was a cleanup of a dated prompt opener that an audit had rated an obvious cost win.